An instruction such as "answer in French from now on" needs to hold for the rest of a conversation, not for one reply. Claude Managed Agents offers an event whose content is privileged system-level context and covers both the current turn and every turn that follows in the session, so the application has no need to resend it each turn. The event type is `system.message`. It requires the agent's primary model to support it: Claude Sonnet 5.5 and later do, for instance, and Claude Sonnet 5 does not.